Rafael configures Claude Code for a team on Vertex and pins the default models that everyone uses. Claude Code's detection of effort and thinking support for one pinned model doesn't match what he expects, and the model menu shows a label his teammates don't recognize.

Environment variables added in Claude Code 2.1.84 (March 26, 2026) handle both problems. The `ANTHROPIC_DEFAULT_{OPUS,SONNET,HAIKU}_MODEL_SUPPORTS` family overrides effort/thinking capability detection for pinned default models on the third-party platforms Bedrock, Vertex and Foundry. The braces stand for three variables:

```text
ANTHROPIC_DEFAULT_OPUS_MODEL_SUPPORTS
ANTHROPIC_DEFAULT_SONNET_MODEL_SUPPORTS
ANTHROPIC_DEFAULT_HAIKU_MODEL_SUPPORTS
```

Rafael sets the one that corresponds to the default he pinned. For the confusing menu entry, the same release added `_MODEL_NAME` and `_DESCRIPTION` variants, which customize the label in the `/model` picker.